**Q: Our Claude Desktop profile covers only update timing and the proxy. One user edited his local config to name a server for running sessions, and now he can't start one. What happened?**

With a profile that sets only app-behavior keys, the connection stays in the local configuration, which users can edit. If a user names a server there to run sessions, Claude Desktop refuses that server and can't start a session. Most app-behavior keys then stop applying too, including the update, restart and re-check timing keys and the network proxy keys. `disableAutoUpdates`, `updateViaUpdatesHost` and `releaseChannel` still apply. To prevent this, set the connection in the profile, or set `deploymentMode` to `1p` (Claude Desktop 4.16336.0 or later) on a device that only signs in to claude.ai.